**`cited_text` can be broader than the sentence it supports**

`cited_text` returns the entire cited slice of a `search_result` block in the Claude Messages API, so it may carry facts the answer's sentence left unused. Take this text block and a `claude-opus-5-6` sentence that mentions only API keys:

```json
"cited_text": "All API requests must include an API key in the Authorization header. Keys can be generated from the dashboard. Rate limits: 1000 requests per hour for standard tier, 10000 for premium."
```

The rate limits come along because they share one text block with the authentication text. Putting them in separate blocks narrows the field.